**`BetaTunnel` object**

`BetaTunnel` is the Claude API object that represents an MCP tunnel. It is what the Get Tunnel endpoint, `GET /v1/tunnels/{tunnel_id}`, returns for the tunnel ID given in the path. Get Tunnel belongs to the Tunnels API, which is in research preview, requires the `anthropic-beta: mcp-tunnels-2026-06-22` header and may change without a deprecation period.